Some paused results from Claude API batch requests with server tools need more than the returned content in order to continue. For these, the `pause_turn` result, which marks a suspended server-side tool loop, is picked up in a subsequent batch that carries both the paused content and the result's resumption token. This procedure applies when the original request turned on Resumable Messages, which are in beta.